`--format-error` does for error responses what `--format` does for regular output in the `ant` CLI, the command-line tool for the Claude API. Its sibling `--transform-error` mirrors `--transform` in the same way. Both apply when the API returns an error. As an example, this command narrows the error for a nonexistent agent to the `error.message` field:

```bash
ant beta:agents retrieve --agent-id agent_011CZZVDfwpymJkThABEftc3 \
  --transform-error error.message --raw-output
```